Before approving time for a reporting exercise, a startup's CTO asks what the finished document about the team's AI coding tool would actually contain. She wants to know whether it goes beyond a cost total.

The Claude Code ROI report generation prompt, in `report-generation-prompt.md` of the GitHub repository anthropics/claude-code-monitoring-guide, asks Claude for a productivity report in seven parts:

1. Executive summary with velocity improvements
2. Usage patterns and engagement metrics
3. Linear issue completion metrics (use actual Linear data)
4. Cost analysis with visualizations
5. Actionable insights based on tool usage patterns
6. Productivity comparison (before/after Claude Code)
7. Recommendations for optimization

Cost is one part of seven. The prompt is run with `claude -p` and draws on two inputs: Claude Code metrics pasted in as JSON, and sprint data reached through the Linear MCP, Claude Code's connection to Linear, which must be configured beforehand.